How many zeros belong after the decimal point? A developer at an online chess academy already knows how large a student's bundle of annotated games is, and wants to turn that size into dollars before asking `claude-opus-5-6` for a study plan.

On the Claude API, `claude-opus-5-6` costs $4 per 1M input tokens. Four dollars divided by one million is 0.000004 dollars per token, and that is the multiplier for a count from token counting, the TypeScript SDK's `client.messages.countTokens` call:

```typescript
const countResponse = await client.messages.countTokens({
  model: "claude-opus-5-6",
  messages: messages,
  system: system,
});
const estimatedInputCost = countResponse.input_tokens * 0.000004;
```

A bundle that counts as 50,000 input tokens comes to an estimated $0.20, and one of 200,000 comes to $0.80. The constant holds for `claude-opus-5-6` and for input tokens only, so the academy must change it when switching models.